**Q: When can a Claude Code scheduled task overwrite an artifact I already published without prompting me? It runs in Accept edits mode.**

The run must be started by the task's schedule or **Run now**, and all of these must hold:

- You can edit the artifact, and it belongs to your own organization.
- You own it, if the publish carries more than the page, such as supporting files.
- It isn't shared publicly.
- If shared with specific people or your organization, viewers don't automatically see each new version.
- The publish doesn't force over a newer version.
- The publish declares no runtime capabilities.
- The existing page holds no grant reaching beyond the page, such as connector calls.

Otherwise Claude asks first or can't make the change. Cloud scheduled tasks are in research preview.